**Q: One team needs a different connection in Claude Desktop than the rest of our Claude for Government fleet. The settings window is locked. Options?**

The window is read-only because the configuration profile from your device management system makes those devices managed. You have two ways to give the team another connection:

- Scope a different profile to their devices in your management system.
- Leave those devices without a profile and use the single-machine setup, in which an administrator installs the app and enters the bootstrap address in the app's built-in configuration window. On a device set up this way, the user can still sign in to claude.ai.

If the devices already have your profile, removing it returns them to local control.